An online furniture retailer generates product descriptions with Claude from three places: Kubernetes pods, a few virtual machines, and one physical server in a warehouse. Someone pasted a long-lived key onto each of them. All three already run Idira's Secure Workload Access (SWA) Agent, and the developer wonders whether one login method could cover everything.

Workload Identity Federation (WIF) on Claude Platform fits. SWA, the SPIFFE implementation in Idira's Secrets Manager, issues each workload a JWT-SVID, a short-lived JSON Web Token carrying its SPIFFE ID. The workload exchanges that JWT-SVID for an Anthropic access token through WIF and uses the access token to call the Claude API.

The exchange works anywhere the SWA Agent runs: Kubernetes pods, virtual machines and bare-metal hosts. The retailer's warehouse server therefore follows the same approach as its pods and VMs.